Ingrid keeps a short list of commands in her settings that she wants exempt from Claude Code's sandbox, the restricted environment for shell commands. She also starts Claude Code as an MCP server with this command:

```
claude mcp serve
```

After updating, she found that her exemption list made no difference there, and she spent an hour hunting for a typo.

There was no typo. Her list is the `sandbox.excludedCommands` setting, and Claude Code 2.1.326 (November 16, 2026) changed `claude mcp serve` to ignore it. Adding entries to the list or rewording them will not affect what happens under `claude mcp serve`, so Ingrid should not build a workflow there that depends on those exclusions. She can confirm her installed version with `claude --version`.